**Prototyping an MCP extension before acceptance**

A Working Group or Interest Group with an idea for extending the Model Context Protocol (MCP) can prototype it inside the MCP organization before it is formally accepted. Work at this incubation stage is not yet officially accepted and is called an experimental extension. The contrasting category, maintained by MCP maintainers, is the official extension. Both were defined in SEP-2133, created 2025-01-21, whose Final text does not reflect changes made to the protocol afterwards.